Consider a nightly job that loads the last few days of Claude Enterprise Analytics API cost data into a warehouse. On Monday, some spend arrives with `product: null`. By Tuesday, a refresh has assigned that spend to `claude_code`. If the job only adds or updates rows by product, Monday's null row survives and the total includes the spend two times. A later refresh can also attach a user to such usage. For re-requested recent days of cost and usage reports, the job should replace stored rows and not merge them.